The `k12-lesson-differentiation` skill in Claude for Teachers rests on research-based differentiation principles. It names two components: the Tomlinson framework and subject-specific access design. The skill applies them when adapting an existing K-12 lesson in math, ELA, science or social studies into versions for students who are below, at or above grade-level proficiency. Its files are in Anthropic's GitHub repository anthropics/k12-teacher-skills.